**Research behavior of Claude Opus 5.6**

Research with search or document tools is one area where Claude Opus 5.6 works differently: it might read more than Claude Opus 5.5, and sometimes more than the task needs. If the extra reading raises costs, a prompt can keep its research focused. Add that prompt in new conversations, which avoids editing earlier turns, something that returns an error by default on this model when thinking blocks are sent back.